An inquiry that ends by blaming one named person has, in nearly every case, quit a question too soon. Finding that "The operator misread the print" identifies only a symptom, while the same evidence read properly can give the root cause: "Two revisions of the print were in circulation and the shop copy was not controlled". So when failures group by operator, Claude is to describe the pattern and leave the individual's competence unjudged. This view and its guidance belong to the root-cause-capa skill in Anthropic's Claude for Manufacturing plugin.